**Why does Anthropic's sample `spawn.sh` call `jq`? I installed it in the sandbox image, and the script still can't find it.**

The script runs on the poller host, so that's where `jq` has to be installed. In the Claude Managed Agents (beta) spawn-script setup, `ant beta:worker poll --on-work` passes the claimed work item to your script as JSON on standard input. The work item can carry a `secret` that Anthropic issues for that session, and the script uses `jq` to pull it out:

```bash
ANTHROPIC_WORK_SECRET="$(jq -r '.secret // empty')"
export ANTHROPIC_WORK_SECRET
```

Once exported, the value can be forwarded with `-e ANTHROPIC_WORK_SECRET`. Pass it only into the sandbox serving that session, and never log it.